Keeping the existing fields of a TestDino manual test case intact during an edit depends on what the update sends. Claude is instructed to include just the fields meant to change, so that the others are preserved. The tool for such edits is `update_manual_test_case`, and the instruction is part of the testdino-manual-tests skill in the TestDino plugin from anthropics/claude-plugins-community.